A retailer running on Claude Platform on AWS has an agent launch a ten-hour demand forecast through an MCP server each night. Nobody writes to the session afterward, and the result keeps getting lost about six hours in.

The forecast is an MCP Task, a long call run by an MCP server in a Claude Managed Agents session with async tools (beta, header `managed-agents-2026-04-01`). On Claude Platform on AWS, the session requires reauthentication 6 hours after the last user event. If that happens before the task ends, the session goes idle with an error and the script doesn't get the result.

Send a `user.message` before those 6 hours pass. That message doesn't reauthenticate a subagent's thread, so a forecast delegated to a subagent isn't protected by it. Run long MCP Tasks on the primary thread.